**A 400 from sending `block_binding` to Claude Sonnet 5.5**

When a Claude API request to Claude Sonnet 5.5 includes `block_binding` and comes back as a 400, check the thinking type. One type on this model rejects that field, which leaves no way to use `drop_block`, the behavior that discards `thinking` blocks invalidated by an edited history. The type in question is the one Claude Sonnet 5.5 has in place of `"disabled"`, and its name is `"between_tools"`.